A software architect doubts that an automated reviewer can see beyond misplaced brackets, since her concern is whether a change fits the design of the whole system. CodeRabbit, whose code review platform uses Claude, has a view on this. In Anthropic's case study, Aravind Putrevu, Developer Relations Lead at CodeRabbit, said: "Claude demonstrates an exceptional ability to grasp not just syntax, but underlying architectural patterns and implementation nuances." Syntax is the surface grammar of a programming language, and Putrevu's claim is that Claude also grasps how the code is structured and the details of how it is implemented. The statement is his assessment, given in explaining why CodeRabbit chose Claude after evaluating multiple AI models, and no Claude version is attached to it. CodeRabbit uses Claude for impact assessments that help teams grasp architectural implications.